**Stopping a sandboxed command from being retried outside the sandbox**

In Claude Code's default sandbox behavior, a Bash command that ran under the sandbox's operating-system write limits may be tried again outside them. If you have a matching allow rule, or the session is in `bypassPermissions` mode, that second attempt can be approved without asking you. To remove the unsandboxed retry entirely, use strict sandbox mode.